**Q: "credential injection temporarily unavailable" in Claude Tag. Retry, or escalate?**

Retry first: wait a minute, then ask Claude to send the request again. In Claude Tag's federated agent access, this HTTP 503, like "injection capacity exceeded; retry the request", points to something that was briefly unavailable. If one particular connection keeps failing the same way, check that the system behind it, your authorization server or your cloud provider, is reachable and healthy. After that check, contact your Anthropic account team.